A code-review bot does its routine work on a Sonnet model and consults a second model on difficult pull requests. Its configuration names Claude Opus 4.8 as that second model. When the developer moved the main model from Claude Sonnet 5 to Claude Sonnet 5.5, the pairing stopped being accepted.

The consultation runs through the advisor tool on Claude Platform, and the model named for it is the advisor. With Claude Sonnet 5.5 (`claude-sonnet-5-5`) as the model making the request, the advisor tool rejects three models as advisors:

- Claude Opus 4.8
- Claude Opus 4.7
- Claude Sonnet 5

Falling back to Claude Opus 4.7 or Claude Sonnet 5 in the advisor role would therefore fail the same way. The bot's migration to Claude Sonnet 5.5 needs to include updating the advisor setting so that it names none of these three.